**Where can Claude run code and work with files?**

Three targets suit an application that needs Claude to run code or use stored files: a Microsoft Foundry deployment that is Hosted on Anthropic, Claude Platform on AWS, or the first-party Claude API. Sending the same request to a Foundry Hosted on Azure deployment produces a 400, and Vertex AI and Amazon Bedrock lack the features altogether. The features in question, each generally available on the three working targets, are code execution, the Files API, Agent Skills (Messages API) and programmatic tool calling.